New tools that appear on an MCP server after you configured your Claude Managed Agents (beta) agent are not left without a rule: the toolset-wide permission policy covers them along with the existing ones. With `always_allow`, those later additions would run unchecked too, and that policy is meant only for a trusted MCP server. The setting in question is `default_config.permission_policy` on the `mcp_toolset` entry, shown here in Python with the server-evaluated `auto` policy:

```python
{
    "type": "mcp_toolset",
    "mcp_server_name": "github",
    "default_config": {"permission_policy": {"type": "auto"}},
}
```